# How to Add a Consent Step to an MCP Client's One-Click Install Flow

These steps follow SEP-1024 (created 2025-07-22, Final status), the Model Context Protocol (MCP) proposal on local server installation. Its controls are **MUST**-level requirements for MCP clients that support one-click configuration of local MCP servers. Because the proposal is a historical record, check the current MCP specification and its changelog for the authoritative requirements before shipping.

1. **Place the step before execution.** The controls take effect before the client executes any command to install or configure a local MCP server. Nothing should run while the user is still deciding.

2. **Display a clear consent dialog.** It has to contain three things:
   - the exact command that will be executed, without truncation
   - all arguments and parameters
   - a clear warning that the operation may be potentially dangerous

3. **Wait for an affirmative action.** Approval must be explicit, for example a button click or a checkbox.

4. **Offer a way out.** The user must have an option to cancel the installation.

5. **Stop unless consent was given.** The client must not proceed when consent is denied, and it must not proceed when consent is simply never provided.

6. **Release the change.** Compliance means updating the client's local server installation flow. A client can deliver that update in a new version without breaking existing functionality.

Expect a visible difference in the user experience: people will see consent dialogs in places where none appeared before.